A deferred server tool call is one the Claude API has not yet run because Claude called a client tool, which your code executes, in the same parallel group. No special marker flags it. Detect it by looking for a `server_tool_use` block whose `id` has no matching result block in the response. An `mcp_tool_use` block from the MCP connector behaves the same way. Server tool calls whose result block is already in that response are complete and need nothing from you.